**The user profile object in the Claude API**

A user profile is the Claude API's record of one end customer of a platform. It comes into being when the platform calls Create User Profile, `POST /v1/user_profiles`. A successful call answers with status 200 and an object whose `type` is `user_profile`. Its remaining fields fall into four groups.

*Identity.* The `id`, a string like `uprof_011CZkZCu8hGbp5mYRQgUmz9`, is what the platform attaches to the requests it makes for this customer. The `name` holds the customer's real-world name and is `null` until the platform supplies one.

*What the platform declares.* `access_type` says how the platform uses the API for this customer. A request that says nothing about it gets `application`, meaning an individual end-user of the platform's product, while `passthrough` identifies a company that the platform resells Claude access to. `external_user_details` holds details that the platform states and Anthropic does not verify, and it is absent under the legacy `user-profiles-2026-03-24` and `user-profiles-2026-08-18` beta headers. `metadata` holds up to 16 key-value pairs.

*Standing.* `enforcement_status` and `enforcement_actions` appear together. In Anthropic's example of a freshly created profile, the status is `unrestricted` and the actions array is empty. `programs` reports the profile's standing in Anthropic programs such as the Cyber Verification Program. It is present when the request sends no user-profiles beta header, and `trust_grants` replaces it under `user-profiles-2026-09-04` and earlier beta headers.

*Time.* In that same example, `created_at` and `updated_at` both read `2026-03-15T10:00:00Z`. Later changes to the statuses that Anthropic reports do not always move `updated_at`, so a status should be read directly.